**I've been reading through the Image Enhancer plugin in the Claude marketplace. My understanding is that its skill covers requests to unblur or sharpen a photo as well as to restore an old one, and that it hands back an actual file. Have I got that right?**

Yes, on both points. The skill, named `image-enhancer`, is one of the components of the Image Enhancer plugin, and its description says to use it "whenever the person asks for a blurry, noisy or old photo to be enhanced, unblurred, restored or sharpened." That covers three kinds of photo and four ways of asking, including unblurring and sharpening. As for the output, the skill delivers the photo as a finished file, and it does so with Image Enhancer by MegaScenes.